A hotel's housekeeping-coordination agent has two months of conversation history but has never saved any long-term notes. Its developer wants Claude to distill lessons from those conversations and wonders whether the notes part of the request can be skipped.

Dreams, in research preview on Claude Managed Agents, fit this goal, but a dream takes a pre-existing memory store as one of its inputs. That is the store Claude verifies, deduplicates and reorganizes. With nothing except session transcripts, the developer creates an empty memory store first and supplies its ID as the `memory_store` input. In the Python SDK, `store_id` below is the empty store:

```python
inputs=[
    {"type": "memory_store", "memory_store_id": store_id},
    {"type": "sessions", "session_ids": [session_a, session_b]},
]
```

The insights drawn from the transcripts arrive in a separate output memory store.